**A teammate wants to ship our Haiku 5.5 agent with thinking disabled because it feels snappier. How do we decide?**

Decide with your eval. The Claude Cookbook's latency optimization guide (November 2, 2026) recommends keeping Haiku 5.5's thinking off only if your own eval shows accuracy holding. The reason is what happened in its claims-agent test: `thinking: {"type": "disabled"}` did make Haiku 5.5 faster, but the gain cost roughly one answer in four, with accuracy at `high` effort dropping from 97.5% to 73.5%. Thinking is the reasoning the model writes before and between its answers and tool calls, and much of its capability comes from there. Run your tasks with thinking on and off, then compare correctness along with seconds. The setting works only at `high` effort or below.